`shared_setting` is the resource name in the granular OAuth scopes for a Zoom Phone user's shared access setting. `phone:write:shared_setting` adds the setting, `phone:update:shared_setting` updates it and `phone:delete:shared_setting` deletes it. The Zoom plugin's `granular-scopes.md`, part of Anthropic's knowledge-work-plugins repository, lists all three in unsuffixed form and also with `:admin` or `:master`, as in `phone:delete:shared_setting:admin`.